The event name `"external_key.failed"` appears in the Claude API's sample response for retrieving an organization webhook endpoint, inside an array called `enabled_events`. In the same sample, the value `"disabled"` sits in the `state` field, and the timestamp `"2019-12-27T18:11:19.117Z"` fills both `created_at` and `updated_at`. The sample belongs to Get Organization Webhook Endpoint, the beta operation at `GET /v1/organizations/webhooks/{webhook_endpoint_id}`.